Visitors to a coworking space get door codes when an agent asks the booking backend to issue one. Following a dropped connection, the backend reread the session's past events, ran every request it found there, and issued several codes a second time.

In Claude Managed Agents, a reconnecting client fetches the session's event history because the live stream has no replay. That history includes calls that were already handled. Each call found there needs two checks before it is started:

- Does it already have a result? If so, leave it.
- Does the client's own record show that it already started this call? If so, do not start it again.

The remaining calls are started and answered, with a `user.custom_tool_result` event for a custom tool. The backend therefore needs its own log of started calls. Sessions that use async tools have separate reconnection guidance.